**Roles for the Claude Tag BigQuery connector's service account**

The Claude Tag BigQuery connector depends on two Google Cloud roles granted to its service account:

- **BigQuery Data Viewer** (`roles/bigquery.dataViewer`) on each dataset Claude should query. Grant it on the specific datasets and not on the project, so Claude can read only those datasets.
- **BigQuery Job User** (`roles/bigquery.jobUser`) on the project, which lets the service account run query jobs.

The two grants together let Claude run read-only queries against the chosen datasets.